Support tickets at a camping-gear store get sorted by a small script written for Claude Haiku 4.5. It caps reasoning tokens, adjusts randomness, and writes the opening `{` of Claude's reply itself to force JSON. Changing the model to Claude Haiku 5.5 produces a 400.

Each of those three habits is rejected by Claude Haiku 5.5, and each has a fix on the Claude API:

- `budget_tokens` gives way to `thinking: {type: "adaptive"}` together with `output_config.effort`.
- Non-default sampling parameters are removed.
- The assistant prefill, meaning a final assistant message that starts Claude's answer, goes away. `messages` ends with a user turn, and structured outputs supply the JSON shape.

```json
{"thinking": {"type": "adaptive"}, "output_config": {"effort": "medium"}}
```

All three need fixing, since any one of them triggers the error.